# Backlog triage: which requests Claude Platform on AWS can't fill today

Claude Platform on AWS uses Claude API endpoints directly and matches the first-party Claude API apart from a list of exceptions. These backlog items all hit that list. The verdicts describe current availability.

**"Authenticate the service with OAuth."** Rewrite the item. OAuth isn't supported, and the two accepted methods are SigV4 and API key authentication.

**"Turn on fast mode."** Close it, since fast mode isn't available on this platform.

**"Point our OpenAI-style client at the AWS endpoint."** Close this one too. No OpenAI-compatible API endpoints exist here.

**"Reach the internal MCP server through a tunnel."** Rescope it. MCP tunnels are missing, so an MCP server is supported only when it is exposed over the public internet.

**"Let users sign in with Claude."** Move it. This beta requires the app to be created in an organization on the first-party Claude API.

**"Try linked billing" and "adopt workload authorization grants."** Park both. Each is a beta that Claude Platform on AWS doesn't offer.

**"Build a dashboard on the Claude Code Analytics API."** Replace it. That API isn't available, and neither is the Claude Code workspace with automatic rate limits. Claude Code usage is reported in the general usage view, without a screen of its own.

Sorted by outcome, OAuth, MCP tunnels, signing in with Claude and Claude Code reporting each have another route. Fast mode, OpenAI-compatible endpoints, linked billing and workload authorization grants are simply unavailable.